**`autoModeEnabled` (Allow Auto mode)**

`autoModeEnabled` is the key behind the **Allow Auto mode** setting in Claude Desktop on third-party (3P). Turning it off removes Auto mode from both the Code tab and the Claude tab. When an LLM gateway or its provider rejects requests for the provider's Auto mode review, turn off this setting together with **Server-side Auto mode checks**, then have users quit and reopen Claude Desktop. These steps stop the failures even after the built-in safety check ends.